Concurrent execution means starting the tool calls from one Claude API response at the same time instead of waiting for each to finish. Its benefit in parallel tool use is lower latency. It is usually safe when the operations are independent of each other and read-only, such as fetching the current time in two timezones. The Claude API does not force this strategy, so the developer picks it based on what the tools do.